**Decision guide: which Cowork finance plugin fits the job**

Plugins turn Claude into a specialized agent for a role. Anthropic added five pre-built finance plugins to Cowork on February 24, 2026, and the task at hand points to the right one.

- **For the baseline work of any finance analyst,** choose Financial analysis. It ranges from market and competitive research to financial modeling, and it includes PowerPoint template creation and quality checking.
- **For deal workflows,** choose Investment banking. It helps review transaction documents, build comparable company analyses, and prepare pitch materials.
- **For research workflows,** choose Equity research. It parses earnings transcripts, updates financial models with new guidance, and drafts research notes.
- **For deal sourcing and diligence,** choose Private equity. It reviews large document sets, extracts standardized financial data, models scenarios, and scores opportunities against investment criteria.
- **For advising on portfolios,** choose Wealth management. It helps advisors analyze portfolios, identify drift and tax exposure, and generate rebalancing recommendations at scale.

A project that begins in a spreadsheet and ends in slides calls for a different feature from the same release. In an early research preview, Claude handles multi-step tasks end-to-end across Excel and PowerPoint and passes context from one Office add-in to the other. The preview was opened to all paid plans on Mac and Windows through the Claude in Excel and Claude in PowerPoint add-ins.

The announcement also carried a statement on finance teams from Sanjay Subramanian, PwC's Anthropic Alliance Leader. He said that "PwC is partnering with Anthropic to bring enterprise-grade agents into the office of the CFO," and he called agentic AI the latest of three waves to reshape professional work, after productivity tools and then cloud and search.